**Fields of `items` in `anthropic_beta_bedrock_memories`**

`items` is the read-only list in which the Anthropic Terraform provider's `anthropic_beta_bedrock_memories` data source returns the results of listing a memory store. Each item has ten read-only fields: `content`, `content_sha256`, `content_size_bytes`, `created_at`, `id`, `memory_store_id`, `memory_version_id`, `path`, `type` and `updated_at`. The `type` field holds one of two values, `memory` or `memory_prefix`.